`tunnel.connectTokenSecret` and `tunnel.tokenVersion` are the two Helm values used to roll out a replacement connect token on a Claude Enterprise MCP tunnel, and each fits a different setup:

* **`tunnel.connectTokenSecret`:** for a token that you store yourself. Create a new Kubernetes Secret and point this value at it.
* **`tunnel.tokenVersion`:** for a token written by a secrets tool. Keep the existing Secret, have the tool write the new token, and change this value to restart the pods.